**Q: I've allowed workflows for my Claude Managed Agents agent. How do I influence when it starts one, and stop it from pulling in arbitrary agents?**

Control is split between you and the agent. In multiagent orchestration (Claude Managed Agents, beta), you choose which capabilities are available: subagents (tasks the agent delegates itself), dynamic workflows (programs it writes to run many agents in the background) and an advisor model. You can also limit the agent to agents that you list.

The timing is up to the agent, which determines when to use whatever you have allowed. Your lever is the system prompt: state there when a workflow run is the right choice. On Amazon Bedrock, the `multiagent_20261001` type that combines these three options is unavailable, as are advisor models.